**Orchestrating many subagents at once**

Developers building with the Claude Agent SDK can spawn subagents, which are specialized agents that each handle a focused subtask. For those who want to know how a large number of them can be coordinated simultaneously, a blog post about agent harness design explains the Claude Code team's approach. The post is at https://claude.com/blog/a-harness-for-every-task-dynamic-workflows-in-claude-code, and the technique it covers is called dynamic workflows.